A deal coordinator at a mid-sized manufacturer spends much of her day in Claude drafting notes and summaries, and her company keeps its transaction documents in an Ideals data room. She wants to look things up in that data room and make changes to it from the same conversation. The Ideals plugin, listed in the Claude marketplace at claude.com/marketplace/plugins/vdr-ideals, is built for this. Its listing describes it in one line: "Search, manage, and update your Ideals project from Claude." The listing page carries an "Add to Claude" link, which opens in a new tab. With the plugin she can work on her Ideals project through Claude, finding documents, managing the project and updating its contents. The listing names tools such as get_folder_documents, create_folder and add_users_to_project.